# Annotated Reference: Issuer and Rule Fields for EKS Workload Identity Federation

Workload Identity Federation (WIF) lets an EKS pod exchange its projected service-account token for a Claude API access token. On the Anthropic side, a federation issuer identifies the cluster that signs tokens, and a federation rule maps matching tokens to an Anthropic service account.

## Issuer

| Field | Value for EKS |
|---|---|
| `name` | A label such as `prod-eks-uswest2` |
| `issuer_url` | The cluster's OIDC URL, equal to the token's `iss` claim character for character |
| `jwks` | `{"type": "discovery"}`, since EKS issuers have a public JWKS endpoint |

Each cluster needs an issuer of its own.

## Rule

```json
{
  "name": "prod-summarizer",
  "issuer_id": "fdis_...",
  "match": {
    "subject_prefix": "system:serviceaccount:reports:summarizer",
    "audience": "https://api.anthropic.com"
  },
  "target": { "type": "service_account", "service_account_id": "svac_..." },
  "workspace_id": "wrkspc_...",
  "oauth_scope": "workspace:developer",
  "token_lifetime_seconds": 3600
}
```

- `issuer_id` holds the issuer's `fdis_...` ID.
- `match.subject_prefix` is compared with the Kubernetes `sub` claim, whose form is `system:serviceaccount:<namespace>:<service-account-name>`.
- `match.audience` is `https://api.anthropic.com`. The pod must project a dedicated token with that audience. The default token from IAM roles for service accounts (IRSA), with audience `sts.amazonaws.com`, should not be reused.
- `target` names the `svac_...` service account.
- `workspace_id` takes a `wrkspc_...` ID.
- `oauth_scope` and `token_lifetime_seconds` are shown with example values, `workspace:developer` and 3600.

A trailing `*` turns `subject_prefix` into a prefix match. Writing `system:serviceaccount:reports:*` is appropriate only when every service account in the `reports` namespace should map to the same Anthropic service account. In any other case, keep the exact namespace and name with no `*`.